**The hidden edit under `"error"` and `"drop_block"`**

`"error"` and `"drop_block"`, the two `prefix_mismatch_behavior` modes on the Claude API, each expose an edit that a downgrade turn concealed. A downgrade turn goes to an older model that cannot read the preserved thinking blocks, so an edit made in it passes unreported. On the next Claude Fable 5.1 turn it becomes an ordinary prefix break: a 400 under `"error"`, or `prefix_binding_mismatch` under `"drop_block"`. Scanning and measuring must therefore cover each turn of a mixed-model conversation, including those after the switch.